**Q: My client treats every idle event in a Managed Agents session as "the agent finished its work." That's safe, right?**

No. In the Claude API's Managed Agents beta, `session.status_idle` says only that the agent paused, and its `stop_reason.type` separates a normal finish from other endings. Two values show the contrast.

With `end_turn`, the agent completed its turn naturally and is ready for the next user message. This is the case your client assumes.

With `retries_exhausted`, the turn ended either because repeated errors used up the retry budget or because an error escalated to `retry_status: 'exhausted'`. `retry_status` is a field on the error inside a `session.error` event.

The other values are `requires_action`, `budget_reached` and `refusal`. Check for `end_turn` explicitly before you report the turn as complete.